**Reporting a security flaw to Anthropic**

A penetration tester believes that he has found a security weakness in Anthropic's software. He has drafted a write-up and is about to guess at an email address, hoping that it reaches the right people.

There is a defined route. Anthropic manages its security program through HackerOne, and vulnerabilities are reported with a HackerOne submission form:

```
https://hackerone.com/4f1f16ba-10d3-4d09-9ecc-c721aad90f24/embedded_submissions/new
```

He should open the form and submit his report there. Anthropic gives this reporting route in its legal and security information for the Claude Science desktop app, which has closed now that Claude Science is in Claude. The form is for reporting vulnerabilities. For general trust and safety information, Anthropic points to the Anthropic Trust Center at trust.anthropic.com and the Transparency Hub at anthropic.com/transparency.